Does strict tool use force a Java project onto the beta side of the Claude API? It does not. In the Anthropic Java SDK the feature runs on the regular `client.messages()` endpoint, and `client.beta().messages()` is unnecessary for it. The tool is defined with the plain `Tool` class, and its input schema uses the nested `Tool.InputSchema` type.